**Turning a spare server into the place where an invoice agent works**

A plumbing supply wholesaler has an agent that matches supplier invoices to purchase orders. The developer wants one Python process on the company's server to wait for jobs all day and handle them as they arrive.

Claude Managed Agents (beta, header `managed-agents-2026-04-01`) calls this an always-on self-hosted worker: a long-running process that polls the work queue continuously. In the Python SDK, `AsyncAnthropic` comes from `anthropic`, while `EnvironmentWorker` lives in `anthropic.lib.environments`. The worker is constructed inside the client's `async with` block, and `worker.run()` begins polling.

```python
import asyncio
import os
from anthropic import AsyncAnthropic
from anthropic.lib.environments import EnvironmentWorker


async def main() -> None:
    environment_key = os.environ["ANTHROPIC_ENVIRONMENT_KEY"]
    environment_id = os.environ["ANTHROPIC_ENVIRONMENT_ID"]
    async with AsyncAnthropic(auth_token=environment_key) as client:
        worker = EnvironmentWorker(
            client,
            environment_id=environment_id,
            environment_key=environment_key,
            workdir="/workspace",
        )
        await worker.run()


asyncio.run(main())
```

The `/workspace` directory must exist beforehand. For shutdown, cancel the worker's task rather than killing the process.